**What's the difference between passing a plain string and passing an object for `agent` when I create a session in Claude Managed Agents?**

The string shorthand uses the agent's latest version at session-creation time. The object form lets you add `version`, which pins the session to one specific version for reproducibility. In the Python SDK:

```python
# Latest version when the session is created
latest = client.beta.sessions.create(
    agent="agent_abc123",
    environment_id=environment_id,
)

# Pinned to version 2
pinned = client.beta.sessions.create(
    agent={"type": "agent", "id": "agent_abc123", "version": 2},
    environment_id=environment_id,
)
```

`version` is optional, so an object that omits it also resolves to the latest version. Two unpinned sessions can end up on different versions if the agent was changed between their creation.